**Claude Tag Bundles and the Terraform data source that reads them**

A Claude Tag Bundle is the unit that groups what Claude may reach when it works in Slack. The documentation of the Anthropic Terraform provider defines a Bundle as a named set of access that Claude can use in a Slack channel or a Slack workspace. Five kinds of access make up that set:

- connectors
- Plugins
- repositories
- credentials
- domains

The Anthropic Terraform provider manages an Anthropic organization and its Claude Managed Agents resources as code. It is public beta, pre-release software, and its README warns that breaking changes may require updates to a configuration. Its only official source address is `anthropics/anthropic`. Among its data sources is `anthropic_beta_claude_tag_bundle`, which looks up a Bundle by the Bundle's identifier.

Bundle identifiers start with the prefix `capp_`. The data source has exactly one required argument, `bundle_id`, a String that takes such an identifier. The schema also lists a read-only attribute called `id`, and it holds the same `capp_` identifier. The two fields therefore describe one value from two sides: `bundle_id` is what the configuration supplies to say which Bundle it wants, and `id` is what the data source reports back.

The Bundle's name plays no part in the lookup. Although a Bundle is a named set, the name is not an argument of `anthropic_beta_claude_tag_bundle`, so a configuration needs the `capp_` identifier in hand before it can read anything about the Bundle.